Mariam maintains an MCP server that gives agents workflow instructions for handling PDF documents. A partner building a host application knows the address of exactly one of these instruction sets and asks how to fetch its details without pulling the whole catalog.

The MCP Skills Extension (SEP-2640, created 2026-04-23, status Final) covers this case. It serves Agent Skills, which are directories containing at least a `SKILL.md`, as MCP resources. Any server that declares `io.modelcontextprotocol/skills` MUST implement `skills/get`, which returns the entry for one skill named by its URI. Mariam's server therefore has to support it, and her partner sends:

```json
{
  "jsonrpc": "2.0",
  "id": 5,
  "method": "skills/get",
  "params": {
    "uri": "skill://pdf-processing/SKILL.md"
  }
}
```

The value of `params.uri` MUST be the URI of the skill's `SKILL.md` file. The directory address `skill://pdf-processing` does not meet that requirement.